The **Restore** button brings back a classic project that was archived when its member upgraded it to the new Projects, the public beta Claude Code feature where Claude coordinates threads. Classic projects are the earlier kind in claude.ai chat and Cowork, and the button is on the archived original's page. Restoring leaves the new project in place, and whatever the member added to the new project isn't copied back.